**Welcome note for a new teammate: who places the cache breakpoints on our threads**

Our agent uses message threads, a beta feature of the Claude Messages API enabled with the `message-threads-2026-08-12` header. The first request creates the thread with the full conversation, `system` and `tools`; later continue requests carry only new messages. A cache breakpoint is a `cache_control` marker, and placing those markers stays our job. Storing a conversation in a thread doesn't cache it. Prompt caching follows the same rules as on requests without a thread.

Each new turn is cached only if its request has a breakpoint. A request with none might still get part of the conversation from the cache.

The simplest setup is a top-level `cache_control` of `{"type": "ephemeral"}` on every request. The API attaches it to the last cacheable block in that request's `messages`, so a turn reads the earlier conversation from the cache and writes itself in. It belongs to the fixed fields, so its value has to match on every request of the thread.

When you mark blocks by hand, position matters. On the create request, a marker on `tools`, on `system`, or on a message block before the final one keeps working on all later turns. A marker on the final block of `messages` writes the cache on that request. Once sent, a marker stays where it is: a continue request can't resend an earlier message, so nothing can be moved or removed.

Keep count as well. A request with `thread` holds at most 4 breakpoints. The top-level one takes a slot, and the markers on the create request's `system` and `tools` take theirs again on every continue request. Markers on messages already stored cost nothing. Exceeding the limit returns a 400 error with the code `thread_unsupported_request`.